**Origin, tree size, root hash: the checkpoint body**

The checkpoint body in the Access Transparency transparency log (a beta Compliance API feature) lists the origin, then the tree size in decimal, then the root hash in base64. With illustrative values:

```text
axt.anthropic.com/25f6429a-3293-49bf-afed-cb312911554b
1207
C6C4HzGRqDNlbu54LWCvpDX0NcB5DRTmLcjM4u5vWUI=
```

The origin is the fixed string that names one organization's log. Further lines are allowed after the root hash. They fall under the checkpoint's signature, and a verifier ignores whichever of them it does not understand.